**Where can I see what each member has spent on Claude Enterprise?**

*Just became an owner of our Claude Enterprise org. Is there one place to see who's spent what this month and bump someone's cap?*

Go to Organization settings > Usage. It lists month-to-date spending for each member and the current status of your spend limits. On self-serve plans, where usage is prepaid, the page also displays the credit balance; sales-assisted plans have no such balance.

You can act on what you find without leaving the page. Limits are adjustable right there, which includes raising the default limit for a seat type or increasing the limits of the specific members who reached theirs.